Priya administers Claude Code for an organization under HIPAA. She has blocked several tools, and then a developer asks her whether a plugin they install would be stopped by those blocks too, or whether only the model is.

By default the two are treated differently. A mod is a Claude Code plugin whose behaviour lives in a hooks module. A mod's own call and a settings hook's call are their author's code, and Claude Code does not hold them to the rules it holds the model to.

The `hipaa-default` mod, whose source is in the `mods` folder of the anthropics/claude-code repository, exists for organizations under HIPAA and closes that gap. It holds those calls to what an administrator blocked or denied. The exception is code that is the organization's own, which passes.